**Does "Deprecated" mean an MCP feature is gone?**

*Our server relies on a Model Context Protocol feature that I just noticed is labeled Deprecated. I panicked a bit. Has it already been taken out of the protocol?*

It hasn't. In the Model Context Protocol (MCP), Deprecated is a state that an individual feature can be given under the feature lifecycle and deprecation policy. A Deprecated feature is still part of the specification, but it is scheduled for removal. The state applies to single features and is separate from the Draft, Current and Final labels that describe whole revisions. A feature that is actually taken out is **Removed**, which may happen in a future revision once the feature has become eligible for removal. The feature you use remains in the specification for now, so plan for its removal.